**Clicking a column header halfway through the results**

A bicycle manufacturer's cost browser lets managers pick several products and page through Claude Enterprise spending. When someone re-sorts the table on page four, the request fails with a 400 error.

Two Claude Enterprise Analytics API rules shape this screen. First, list parameters use bracket notation, repeated once per value:

```
products[]=chat&products[]=claude_code
```

Second, on the cost and usage endpoints, a pagination cursor (the marker for fetching the next page) is bound to the query that issued it. Sending an old cursor after changing `products[]`, `group_by[]`, `order_by`, the date range or any filter returns a 400 error. The re-sort changed `order_by` while reusing the page-four cursor.

The browser should hold every parameter steady while paging. Whenever a manager changes the sort, grouping, dates or filters, it discards the cursor and requests the first page without one.